Java code that chains an effort call right after `.model(...)` and `.maxTokens(...)` will not compile, since the Claude API request builder, `MessageCreateParams.Builder`, has no `.effort()` method. The parameter sits one level down. Build a nested object that holds the effort level and pass that object in; its class is `com.anthropic.models.messages.OutputConfig`, and the Java SDK builder method that receives it is `.outputConfig(...)`.

```java
.outputConfig(OutputConfig.builder()
    .effort(OutputConfig.Effort.HIGH)
    .build())
```